**Did giving everyone at Canto access to Claude raise productivity by itself?**

Not much, according to CEO Wain Kellum in Anthropic's customer story. Canto, a digital asset management software company, made Claude available to the entire company. It found that access alone has little impact on productivity until a person has enough experience with the tool to understand what's possible. Kellum said Canto could have slow-rolled the process but chose not to. The company wanted to get down the learning curve as quickly as possible so that it could collectively start building a different, faster, and more efficient operating model.